Developers on a release engineer's team keep complaining that automated checks take too long, and she can only learn whether a speedup worked after it has run for real.

Boris Cherny told how Fable handled this for his team, in the Ramp episode of Office Hours with Boris Cherny. Using a dynamic workflow, where Claude orchestrates subagents, Fable reduced CI time "from, I think, 18 minute P50 to 6 minute P50." P50 is the median, and the "I think" is his own hedge.

The gain came from repeated profiling and one optimization after another. Once code landed, Fable used a routine to schedule itself to run a day later and get real production data. It repeated this for days on end until it had landed the wins, and it showed Cherny a chart when it was done.